**How to get an Anthropic API key in four steps**

These steps produce a secret API key for making requests to the Anthropic API, following the setup used in the Claude Academy course "Building with the Claude API". All of them take place in the Claude Console.

1. **Sign in.** Go to the Claude Console and sign in. If you don't have an account yet, create one.
2. **Check your credit.** Open the Billing page and look at your credit. If you have none, add some on that page.
3. **Create the key.** Open the API keys page and click **Create key**. The Console may begin by asking where your code runs; for this course, the answer is **Somewhere else**. If the question doesn't come up, carry on. Next, fill in the dialog that describes the new key.
4. **Copy the key.** Do this as soon as the key appears, because the Console displays the full value only once.

The last step is the one that can't be repeated for the same key. If you lose the key after that single display, return to the API keys page, click **Create key** again, and copy the new key when it is shown.